**Unified Claude experience on Pro, Max, and Ultra plans**

The unified Claude experience, which brings chat and Claude Cowork into one conversation, has no settings to enable on Pro, Max, and Ultra plans. When an account moves to it, the user's chats, tasks, projects, and settings come along. The move goes one way on these plans: once an account is in the unified experience, it can't switch back to separate **Chat** and **Cowork** options.